**Our mail admin issued a password ending in a backslash. Can I escape it somehow in `.env` for self-hosted Claude Managed Agents on Docker Compose?**

That password can't be used, so ask for another. On Docker Compose, the SMTP password can't end in a backslash, and it can't have a backslash right before a single quote. The value goes in `.env` inside single quotes:

```text
CMA_MAIL__PASSWORD='your-password'
```

A single quote within the password is allowed when you write it as `\'`. For example, the password `blue'kite7` is entered like this:

```text
CMA_MAIL__PASSWORD='blue\'kite7'
```

Once `.env` has the new password, restart the server so that it can sign in to the SMTP server and send risk detection alerts.